**Keeping or leaving behind personal work during a Claude Enterprise domain claim**

Someone whose personal Claude account is covered by an Enterprise domain claim has 30 days to sign in and decide what happens to their work. To carry chats, projects, files, and memory into a new account in the Enterprise workspace, they pick "Merge and join". To begin with a clean Enterprise account, they pick "Join fresh". Data migration is unsupported when the organization has turned on HIPAA readiness or customer-managed encryption keys (CMEK). There the claim and its notifications proceed normally, yet no personal content transfers and "Join fresh" is the only route.